**The Preferred browser setting**

**Preferred browser** sets which browser Claude uses by default, and you can change it at any time:

1. Go to **Settings > Capabilities** and find **Where Claude works**. If that heading isn't there, go to **Settings > General** and find **Tasks**.
2. Under **Preferred browser**, choose **Built-in browser** (the one that comes with Claude Desktop) or **Chrome (Claude in Chrome)** (the extension).

In the legacy layout, where the message box shows **Chat** and **Cowork**, the setting is in **Settings > Cowork**.